**The LLM-as-judge prompt in the Claude Cookbook RAG guide: grading rules**

The LLM-as-judge prompt in the Claude Cookbook guide "Retrieval augmented generation" is the text sent to Claude Sonnet 5.5 so that it can grade a generated answer. It supplies three inputs: the question, the correct answer and the generated answer. Claude is told to pay attention to substance and to ignore small changes in wording. Two conditions make an answer incorrect: a critical piece of information is missing, or the answer directly contradicts the correct one. The inputs appear in a Python f-string:

```text
Question: {query}
Correct Answer: {correct_answer}
Generated Answer: {generated_answer}
```